**If I omit `thinking` entirely, what do I get?**

*Never set that parameter in my Messages API calls. Is Claude reasoning or not? And can I force it one way or the other?*

Adaptive thinking, in which Claude determines per request whether to think and how much, is on by default in the Messages API. Some models have it off by default and think only when asked. For those, send:

```json
{"thinking": {"type": "adaptive"}}
```

That setting works on models that think by default too, so one request shape covers both kinds. Going the other way is conditional:

```json
{"thinking": {"type": "disabled"}}
```

This value turns thinking off only on models that accept it. Even when adaptive thinking is on, your code must handle responses with and without thinking blocks.